**Using Claude API async tools. I sent the `running` result, and the job finished while that request was still in flight. Can't I just append a second `user` message with the outcome?**

No. Two results for the same call must have a response from Claude between them. Splitting them across back-to-back `user` messages doesn't count as separation, because the API merges consecutive `user` messages.

Hold on to the finished output until the in-flight request returns. Then put it in the message that follows Claude's response, as a `tool_result` block with the original call's `tool_use_id`. That block is the late result, the follow-up to a call that you first answered with `"status": "running"`.